When should the server tell Zoom that it got the message? Aiko, a backend engineer at a firm that runs virtual conferences, is writing the endpoint that receives notifications such as `meeting.started`, and she is unsure where the success response belongs.

According to the Zoom plugin's guide "Automatic Skill Chaining: REST API + Webhooks" (anthropics/knowledge-work-plugins), webhook ingestion should always return `200` after the event has been durably enqueued or persisted locally. The order matters: the event is stored first, and the acknowledgement follows.

This matches the guide's reference architecture, where webhook ingress handles signature verification and URL validation, then hands events to a queue that event processors read from. In the example handler, a bad signature is rejected and an accepted event ends with a `200`:

```js
if (!verifySignature(req)) return res.status(401).send('invalid_signature');
// ...
return res.status(200).send('ok');
```

Aiko places her enqueue step between those two lines.